How does a Plugins API installation setting refer to one particular group? A Claude Enterprise developer who wants to control a single group's use of an organization-owned plugin sets it with `POST /v1/organizations/plugins/{plugin_id}/installation_settings/{target}` and needs that group's ID. The ID carries the prefix `rbac_group_`, and the place to look it up is the group endpoints of user management.